**Quick comparison of stdio vs streamable HTTP for MCP?**

The transport selection table in the best practices reference of Anthropic's mcp-builder skill (GitHub repository anthropics/skills) compares them on four criteria. For deployment, stdio is local and streamable HTTP is remote. On clients, stdio serves a single one while streamable HTTP serves multiple. Complexity is rated low for stdio and medium for streamable HTTP. Finally, stdio is marked as not real-time, whereas streamable HTTP is real-time. A single local client points to stdio; remote, multi-client or real-time needs point to streamable HTTP.